**Invite only** is the default setting for how people join an Enterprise Admin Console organization, the Claude organization that holds a Claude Desktop 3P configuration hosted by Anthropic. With it, only invited people can join, which suits a pilot. For a wider rollout, JIT or SCIM provisioning is the option to use: it lets people join at their first sign-in, or it syncs them from the organization's directory.